Plugin skills in Claude Code are namespaced. A plugin is an installable bundle of skills, hooks, subagents, and MCP servers, and a skill delivered that way carries the plugin's name ahead of its own:

```text
/my-plugin:review
```

Here `my-plugin` is the namespace and `review` is the skill. The namespacing is what lets multiple plugins coexist.